People who want to build a website or mobile app and have it hosted, while relying on the Claude subscription they already hold, can find a plugin for that purpose in the Claude marketplace. The plugin is called Floot. Its listing presents it as a way to "build and launch real apps from Claude," covering websites as well as mobile apps.